`anthropic-version` and `anthropic-beta` are headers of the Claude API's Get Organization Webhook Endpoint operation, `GET /v1/organizations/webhooks/{webhook_endpoint_id}`, and they differ in whether they can be omitted. `anthropic-version` is an optional string. `anthropic-beta` is an array of AnthropicBeta values and must include `webhooks-2026-10-07`, because a request without that beta header returns `404`.

```bash
-H 'anthropic-version: 2026-10-21' \
-H 'anthropic-beta: webhooks-2026-10-07'
```